Keeping Claude's inputs and outputs on premises became possible for some enterprises with an Anthropic announcement dated Dec 2, 2026. According to that announcement, an enterprise located in an approved geography can now run Claude inside a data center of its own. The condition on geography applies to every such deployment. Anthropic calls the offering Claude via AWS AI Factories.